**I'm writing the ownership doc for our platform team. With `config.type: "self_hosted"` on Claude Managed Agents, which security items get our name next to them?**

Tool execution (bash, file operations, code) moves into your container, and these duties move with it:

- **Container hardening**, such as running non-root, using a read-only root filesystem and dropping capabilities.
- **Egress restriction** for the sandbox, which has no default restriction.
- **Custody and rotation** of `ANTHROPIC_ENVIRONMENT_KEY`, the credential for the environment's work queue.
- **Least privilege** for the process that runs tools.
- **Log retention and redaction.**

The agent loop itself stays on Anthropic's orchestration layer. For comparison, in a `cloud` environment Anthropic runs the container and handles its lifecycle, hardening and networking.